One client object is enough for a whole Claude Managed Agents (beta) workflow in Python: defining an agent, defining its sandbox, starting a session and exchanging events. After importing `Anthropic` from the `anthropic` package and constructing it, a developer reaches those four jobs through `client.beta.agents`, `client.beta.environments`, `client.beta.sessions` and `client.beta.sessions.events`. All four paths share the prefix `client.beta`.

```python
from anthropic import Anthropic

client = Anthropic()

environment = client.beta.environments.create(
    name="demo-env",
    config={
        "type": "cloud",
        "networking": {"type": "limited", "allow_package_managers": True},
    },
)
```